**The `.tar.gz` release archive and what its name tells you**

A release archive is the `.tar.gz` file in which each version of self-hosted Claude Managed Agents is delivered, for deployments on Kubernetes and on Docker Compose alike. Its file name carries the release number, so the archive used at install time identifies what a deployment runs. A number below 0.20.0 means that the deployment should be upgraded. However old that number is, the intermediate releases don't have to be installed first.